**I treat `unknown_error` on a workflow run as a random crash and `program_error` as the same thing. Is that fair?**

They can point to different causes. Besides its stated limits on threads, lifetime and open runs, Claude Managed Agents (beta) limits dynamic workflows in other ways. After a run has started, going over one of those other limits ends it with `result.error.type: "unknown_error"`. A workflow found to break a rule for workflows that is not a limit ends with `result.error.type: "program_error"`. In both cases a `workflow_run.error` event comes first.

There is also an earlier outcome: a workflow that the server refuses at the start gets a `workflow_run.error` and no run at all. So that event alone doesn't tell you that a run ever existed.